**Q: Claude guesses a contact ID instead of opening my picker widget. Why?**

Check whether the tool's description mentions the picker. According to the `build-mcp-app` skill (version 0.1.0) in Anthropic's `mcp-server-dev` plugin, Claude sees only the tool description when deciding what to call. The skill therefore says that an MCP app tool (one whose results render in an inline chat widget) must mention its widget in the description. Wording such as "Opens an interactive picker" is what the skill says makes Claude reach for the tool rather than guess an ID. The skill's own `pick_contact` example does this:

```typescript
description: "Open an interactive contact picker. User selects one contact.",
```